A volunteer who maintains software for an animal shelter's hotline wants to change when one call line is open. He guessed the permission name from the pattern of the others and cannot find his guess in the list.

The entry uses a different verb. The granular scopes reference in the Zoom plugin for Claude (repository `anthropics/knowledge-work-plugins`) lists the OAuth scope, the permission string an app requests, for each Zoom Contact Center endpoint. "Update a queue's operating hours" appears with the action `patch`, where other queue updates, such as "Update a queue", use `update`. The two scopes for a queue's operating hours are:

```
contact_center:read:queue_operating_hours:admin
contact_center:patch:queue_operating_hours:admin
```

The first goes with getting a queue's operating hours and the second with updating them. His app requests both so that it can show the current hours and then change them.